A newly hired security generalist at a publishing house has a mixed list for the week. One employee appears under different names in several systems, a manager wants to know what happened recently, the team wants to see where its compliance falls short, and nobody is sure which open problems are worst. He would like a structured starting point for each.

The Reco connector for Claude, which links Claude to a Reco tenant through Reco's MCP server, comes with four guided workflows:

1. Resolving an identity across systems
2. Investigating recent activity
3. Running a compliance gap analysis
4. Surfacing the highest-severity open issues

His tasks line up with them in order. The employee with several names calls for identity resolution, the manager's question for the recent-activity investigation, the compliance question for the gap analysis, and the prioritization problem for the workflow that surfaces the most severe open issues.